**Our staff keep dismissing the Claude Desktop prompt to switch into our org. Can I take away the "Not now" button?**

Yes. In the Enterprise Admin Console, go to **Organization settings > Desktop 3P > Connection**, find **Desktop sign-in**, and turn on the **Require this organization in Claude Desktop** switch. That removes **Not now** from the **Switch and restart** prompt. Users see the prompt the next time Claude Desktop starts or the next time they sign in, and they have no way to dismiss it. Browsers aren't affected by the switch. One exception applies to devices with a managed profile: if the profile sets an inference provider or bootstrap keys, the prompt doesn't show while the app is open on the profile's configuration.